`/auto-mode-setup` in Claude Code runs its scan in the background and then shows you a draft of entries for auto mode, the mode where a classifier reviews tool calls in place of routine permission prompts. The draft is accepted or discarded as a whole. When only one entry needs adjusting, accept the draft and afterwards edit `~/.claude/settings.json`, which is where Claude Code writes it.